The Azure Marketplace offer for Claude is what you subscribe to when you start using Claude in Microsoft Foundry, where usage is paid through the Azure Marketplace. The subscription step appears on your first Claude deployment. In the new Foundry portal, you review the Azure Marketplace terms, select an industry, and select **Agree and Proceed**, which accepts the terms and subscribes you to the offer.